A wine importer's agent on `claude-opus-5-6` checks vintages on producers' sites. Its executor takes a snapshot after every click and keystroke so that Claude is never working blind, and the conversation fills with near-identical images.

Those per-call snapshots aren't needed with the browser use tool (`browser_toolset_20260801`). When Claude sends several member calls in one turn, a batch action, it typically finishes with an observation call: `screenshot`, `read_page`, or `get_page_text`.

The application can also volunteer one observation per batch to save a round trip, by adding a fresh screenshot or accessibility tree as an extra content block on the final result. Tab-management calls are the exception, since results for `new_tab`, `switch_tab`, `close_tab`, and `list_tabs` must be exactly one `browser_state` block. If a batch runs `left_click` and then `switch_tab`, the extra block goes on the `left_click` result.